# Decision Record: Why Mintlify Chose Claude

This record summarizes the model selection described in Anthropic's case study of Mintlify, a developer documentation platform.

**Problems to solve.** Two issues persisted among Mintlify's customers. Developer relations teams were swamped by repetitive questions, and enterprise customers with thousands of API developers spent significant support resources answering what the documentation already covered. Documentation also lagged behind rapidly evolving codebases: endpoints changed, examples aged and parameter names drifted, often for weeks or months before anyone noticed, and writers manually reviewing commits could not keep up.

**Criteria.** Mintlify tested multiple AI providers with one metric for each of two products. For the AI assistant, which answers documentation questions, it measured resolution rate. For the documentation agent, which generates pull requests to correct docs, it measured merge rate.

**Finding.** Claude consistently outperformed the alternatives on resolution rate and on merge rate, according to the case study.

**Technical factor.** The extended 200k context window in Claude Opus 4.5 proved essential. A documentation site often spans hundreds of pages of APIs, SDKs, tutorials and reference materials. Handling a whole documentation codebase in one request avoided chunking the content and losing context, so the assistant could give more accurate and contextually relevant answers.

**Engineers' view.** Nick Khami, an engineering manager at Mintlify, described the team's preference in these words: "Our engineers find Claude the best for programming—everyone prefers it relative to all other models we have tried." He also said, "Everyone on our team is writing far more code using Claude than they are manually."